**Finding which groups have Claude Code managed settings, and in what order**

An administrator of a Claude Enterprise organization may need to know which RBAC Groups carry their own Claude Code managed settings and which of them ranks above the others. One call answers both questions, because the groups come back with the highest precedence first. That call is List RBAC Group Claude Code Managed Settings, sent as `GET /v1/organizations/claude_code/managed_settings/rbac_groups`. Organizations outside Claude Enterprise cannot use it, and the Claude Code Managed Settings API that contains it is still a beta.